**Old hand with admin APIs, new to this one. In my experience the right scope means full control. Is that true for Claude Tag domain entries?**

Not entirely. The Claude Tag API (beta, Claude Enterprise only) requires `write:claude_tag` to change domain entries, the rules in a Bundle that allow or block Claude's requests to hosts. Two restrictions apply beyond the scope.

The first is about the organization. Some organizations can't add or update entries, and that group includes organizations that store data outside the US.

The second is about the Bundle. Some Bundles can be changed only in claude.ai, and the API can't change them. The Bundle that an on-call setup attaches is one of these.

Both cases named here are examples, so check how your own organization and Bundles are treated before building automation.